CLAUDE.md is a context file for Claude Code, kept in a team's repository. It gives Claude what a new joiner on the team would need to know, across four kinds of content: the team's conventions, the commands used in the repo, the architecture, and the mistakes the team sees most often. Claude reads the file at the start of every session, so this context is available each time work begins.